**Q: Our PHP app raises `maxTokens` when it resumes a turn. Harmless for caching? We're on Claude Models on Google Cloud (Google managed).**

Not necessarily. On Claude Models on Google Cloud (Google managed), a change to `max_tokens` can cause another prompt cache write on a Resumable Messages request, and `maxTokens` is the PHP name for that parameter. The other spellings are `.maxTokens()` in Java and `MaxTokens` in C# and Go.

The order of the request's JSON fields can cause another cache write on this platform too. If your PHP code shows unexpected cache writes on resuming requests, check both whether `maxTokens` changed and whether the fields were sent in a different order. Resumable Messages is in beta on this platform.